**A script I inherited calls `anthropic.Anthropic()` with no arguments, and I'd prefer not to edit it. Can I still send its requests to another server?**

Yes, through the environment. The Anthropic Python SDK accepts the server address in two ways: the `base_url` argument of `Anthropic(...)`, or the `ANTHROPIC_BASE_URL` environment variable. Since you want the file untouched, set the variable when you launch it:

```bash
ANTHROPIC_BASE_URL=http://my.test.server.example.com:8083 python script.py
```

If you later decide to put the address in the code, the constructor form does the same job:

```python
from anthropic import Anthropic

client = Anthropic(base_url="http://my.test.server.example.com:8083")
```